Marisol runs a small advisory practice, and a new client has arrived with a portfolio built over many years. She wants to sketch ways of moving it toward a different strategy while keeping taxes in view, and she would like to do that work from Claude.

The Claude marketplace on claude.com lists a connector for this purpose: J.P. Morgan Asset Management (55ip). It lets advisors develop and analyze personalized, tax-aware portfolio transition scenarios. A portfolio transition is the move of a client's existing holdings into a new investment strategy, and each scenario is one possible version of that move. The listing page has an "Add to Claude" link.

One condition decides whether Marisol can use it. The listing states: "This Connector capability is for existing 55ip clients only." Before she goes further, she has to confirm that she is already a 55ip client.